# Exercises: which SKILL.md frontmatter is valid?

Each Agent Skill has a `SKILL.md` file that opens with YAML frontmatter. Judge the four samples, then compare with the answers.

**A**
```yaml
name: managing-databases
```

**B**
```yaml
name: Anthropic Helper
description: Runs database tasks. Use when the user asks about a database.
```

**C**
```yaml
name: writing-documentation
description: <task>Writes docs</task>
```

**D**
```yaml
name: processing-pdfs
description: Extracts text from PDF files. Use when the user needs the text of a PDF.
```

## Answers

**A is invalid.** Two fields are required, `name` and `description`, and the second is missing. Supplying an empty `description` would not fix it, since the value must be non-empty.

**B is invalid.** A `name` may hold only lowercase letters, numbers and hyphens, so the capitals and the space break the rule. Rewriting it as `anthropic-helper` still fails, because `anthropic` is a reserved word, as is `claude`. Any replacement must also stay within 64 characters and be free of XML tags.

**C is invalid.** XML tags are not allowed in `description`. The text has a second weakness: it says what the Skill does but never when to use it, and a description should cover both within its 1,024-character maximum.

**D is valid.** Both fields are present and within their limits.

## Follow-up question

*How much of sample D's Skill is in Claude's context at startup?* Only those two values, alongside the name and description of every other Skill. The rest of `SKILL.md` is read when the Skill becomes relevant, and additional files only as needed. From the moment the body loads, its tokens compete with conversation history and other context, so it should still be concise.